The diff mod is the plugin built into Claude Code that provides `/diff`, a pane showing the session's uncommitted changes beside the transcript. It runs no git when a session starts. The mod runs one `git rev-parse`, at the root that `vcs.detect` named at the start, at the moment `/diff` or the first edit that may open the pane first needs the repository. An answer of no repository is kept as well, until `/clear` or `/resume` forgets it.